`CLAUDE_CODE_DISABLE_BUNDLED_SKILLS=1` removes bundled skills and bundled workflows from Claude Code, but it treats built-in commands differently. A built-in command like `/init` can still be typed, although it is hidden from the model. The `/doctor` command also stays typable, just as the built-in commands do. Hiding `/doctor` is the job of a separate environment variable, `DISABLE_DOCTOR_COMMAND`.